A data scientist downloads only the notebook file for the Claude Cookbook's MongoDB Atlas and Claude Managed Agents recipe, runs the install cell without trouble, and then can't import `mongodb_on_cma`. The install line looks complete, so what is missing?

```python
%pip install -q "anthropic>=2.0.0" pymongo python-dotenv cryptography pyjwt
```

That command installs PyPI packages only. The Anthropic Python SDK drives Managed Agents through `client.beta.*`, `pymongo` is the host-side data path to MongoDB, and `cryptography` together with `pyjwt` signs and verifies the AP2 mandates used in the example. `python-dotenv` is installed alongside them.

The notebook also imports two things that live next to it in the repository: the `mongodb_on_cma/` package and `utilities.py`. The fix is to run the notebook from a clone of the repo rather than from a lone downloaded file.